# Troubleshooting: an MCP extension stopped interoperating after an update

**Symptom.** A Model Context Protocol (MCP) client and server that use the same extension no longer work together after one side picked up a newer revision of it.

The checks below rely on SEP-3392 (Extension Lifecycle, created 2026-09-25).

**Check 1: was the extension opted into?** Extensions are disabled by default and need explicit opt-in, whichever stage they are in. SDKs also keep the autonomy that SEP-2133 gives them.

**Check 2: find the stage.** In an `ext-<area>` repository the specification MUST be at `specification/<stage>/<name>`, a file or directory under `experimental`, `beta` or `stable`. That directory MUST match the stage and is the only required marker, and an extension MUST NOT appear under two of them. Everything in an `experimental-ext-<name>` repository is Experimental.

**If the stage is Experimental,** the breakage is permitted. Extension Maintainers, the people listed in the repository's `MAINTAINERS.md`, MAY merge breaking changes without notice, deprecation or Core Maintainer review. Implementers MUST NOT expect compatibility between two revisions. The remedy is to pin to a tag or commit, which implementers SHOULD do. Confirm too that the extension is still active, because Core Maintainers can archive it, or its experimental repository, at any time.

**If the stage is Beta,** read the changelog. Each breaking change MUST be recorded there with the revision that introduces it. Look also at the Working Group or Interest Group channel, where Extension Maintainers SHOULD announce a breaking change before merging. Beta changes get no further Core Maintainer review after entry. Breaking changes are allowed, although they SHOULD be infrequent and batched, and additive changes such as new optional fields or capability flags SHOULD be preferred.